`cmek_preserve` works as an `activity_types[]` filter value on the Claude Platform Compliance API Activity Feed, in the same position where `anthropic_access` selects human-access events. This curl request lists the Access Transparency events that record Anthropic preserving content:

```bash
curl --fail-with-body -sS -G \
  "https://api.anthropic.com/v1/compliance/activities" \
  --data-urlencode "activity_types[]=cmek_preserve" \
  --data-urlencode "limit=50" \
  -H "x-api-key: $ANTHROPIC_COMPLIANCE_ACCESS_KEY" \
  -H "anthropic-version: 2026-10-21"
```

The returned events have the same fields as `anthropic_access` events and differ only in type, so a parser written for one handles the other.